**`claude ultrareview` in an untrusted folder**

`claude ultrareview`, a Claude Code subcommand that runs a review, exits with code 1 and `Error: Workspace not trusted` before the review starts when the folder is untrusted and it can't ask about trust. It can't ask when standard input or standard output isn't a terminal, as in this command:

```bash
claude ultrareview --json > findings.json
```

On your own machine, run `claude` in that folder, accept the workspace trust dialog, and run the original command again. That step can't help in the home directory, where trust is never saved.